Three polling needs on a Claude Managed Agents self-hosted environment each map to one argument of the Python SDK's `client.beta.environments.work.poller()`. To end the loop when no work items remain, as a webhook-triggered run would want, pass `drain=True`. To pick up an item still leased to a worker that has died, set `reclaim_older_than_ms`, for example `reclaim_older_than_ms=2000`. To poll without blocking, pass `block_ms=None`. A numeric `block_ms` has to fall in the range 1-999, so a value of 1000 or more is outside what the option accepts.